**QuickStart's tools in Claude are all records, reports, preferences and attachments, right? Nothing else?**

Not quite. Those groups account for 21 of the 24 tools in the Claude marketplace listing for QuickStart, the plugin described as "AI-powered accounting". Three tools stand outside them: `notifications`, `todo_list` and `submit_contact_support_request`. Their names refer to notifications, a to-do list and sending a request to contact support. Two of the three, `notifications` and `todo_list`, are named with a noun alone, unlike verb-led tool names such as `run_report` or `update_record`.